**Worked example: a statistics student sets up a learning partner**

Maya is taking statistics and following the Claude Academy course AI Fluency for Students. She sets aside the 15-30 minutes that the course estimates for configuring an AI learning partner. She uses Claude, although the exercise also allows another AI assistant.

She could continue her conversation from Lesson 1 of the course, but she opens a new one. Because she is starting fresh, she shares the learning context document from that lesson. She then adds the video transcripts from lessons 1 and 2 to help the AI understand AI Fluency and her approach, and writes:

```
I want to configure you as a study buddy for ongoing use.
I want help learning, not completing assignments.
```

Next come study protocols, which are instructions for particular learning needs. Maya takes three from the course's examples:

```
Problem-solving: Guide me with hints and questions, don't solve it for me
Concept review: Test my understanding with progressively harder questions
Exam prep: Quiz me and explain why wrong answers are wrong
(and why correct answers are correct)
```

She intends the first for problem sets, the second for revisiting confidence intervals, and the third for the week before her midterm.

Maya also has a part-time job and a project due, so she adds the course's two planning protocols. For general planning, she asks Claude to gather information from her about her various commitments, so that she can plan coursework and other activities herself. For the project, she asks it to help test her understanding of the assignment brief until she is sure what is expected of her.